Turning ultracode off in a running TypeScript Agent SDK session leaves the current effort level untouched, so changing both means naming both keys in one call. Clearing ultracode switches it off just as `false` would, even if a settings file holds an `ultracode` value. Clearing effort lands on the model's own default level and bypasses both the `effort` option of `query()` and any settings-file level. These results come from `ultracode: null` and `effortLevel: null` in `applyFlagSettings()`, available in streaming input mode.

```typescript
// q is the Query object; effort stays at its current level
await q.applyFlagSettings({ ultracode: null });
```